The dashboard for a video game localization pipeline shows every thread in a session and warns when the agent nears its cap on helpers. Its developer sees extra rows appear whenever the agent asks a second model for guidance, and the warning fires too early.

Those rows are advisor threads. In Claude Managed Agents (beta), each consultation with the advisor, a model that the primary thread asks for guidance, runs as its own thread. Such threads are included in the session's thread list, yet they don't count toward the 25-child-thread limit, so the dashboard should skip them in its count.

They are easy to recognize. The thread's `agent` field has the advisor form and carries the model that was configured, as in this example with Claude Opus 5.6:

```json
{"type": "advisor", "model": "claude-opus-5-6"}
```

The `parent_thread_id` of an advisor thread is the session's primary thread, so the dashboard can nest the row there.